Priya maintains a note-keeping service for her company's support agents. Her script already saves small text documents for an agent through `api.anthropic.com`, but her team now reaches Claude through Google Cloud, and she wonders whether that step has to be rebuilt.

It doesn't. The call she is making is the Claude API's Create a Memory endpoint, `POST /v1/memory_stores/{memory_store_id}/memories`, which adds a memory (a text document at a path) to a memory store. The same endpoint can be called through Google Cloud (Anthropic managed). On that route the host is `claude.googleapis.com` in place of `api.anthropic.com`, and the API path sits behind a prefix naming her Google Cloud project and workspace. The request carries the beta header `anthropic-beta: agent-memory-2026-07-22` and, in Anthropic's example, a bearer token from the gcloud CLI.